**When input data gives a time with no zone**

A skill in Claude for Manufacturing may read a naive timestamp, one that lacks a time zone, and it may not hand that value to another skill as it stands. It first checks the source clock declarations in the `## Plant context` block to resolve the zone. If that fails, it marks the field unresolved and assumes nothing. `skills/onboarding/reference/time-config.md` covers time handling, and the handoff contract rule that imposes this behavior is "Every timestamp carries its zone".